**What does "check each tunnel" actually involve after a suspected MCP tunnel compromise?**

*Our Claude Enterprise runbook says to check every tunnel, but nobody on my team knows what we're supposed to be checking.*

You're verifying that the certificates and tokens on each MCP tunnel are ones your organization can account for. It takes two people. The engineer who runs the tunnel stack builds a list of the certificate authorities (CAs) that should be present, identified by fingerprint. An Owner (Owner or Primary Owner) then takes that list, compares it with **Certificates** on the tunnel's page, and checks each token too. The check runs when a step of the compromise response sends you to it, and afterward you go back to that step.